Claude Code 2.1.172 included three additions touching plugins, telemetry and browser tools. The `/plugin` command gained a search bar for browsing a marketplace's plugins. The OTEL metric `claude_code.lines_of_code.count` gained a `model` attribute. Tool loading for Claude in Chrome was improved so that the browser tools load in a single batched call, where previously there had been one call per tool.